A construction firm's project managers split their days between an office computer, a browser on a shared site laptop, and a phone in a jacket pocket. Marco, who supports them, wondered whether Claude's combined chat and Cowork experience would reach all three or only one of them.

Unified Claude, Anthropic's single experience for chat and Cowork, is generally available to Claude Enterprise organizations on web, desktop, and mobile. That list matches the three ways Marco's colleagues work: the browser on the site laptop is web, the office machine can run desktop, and the phone is mobile. With Unified Claude on for the firm's Enterprise organization, a manager on any of these starts a conversation as a chat, and Claude continues it in an Anthropic-managed cloud sandbox when the task needs code or files.